**Q: I'm new to administering Claude for my company and still working out what to switch on. What was Anthropic's November 2026 Rearview Roadmap webinar going to teach people like me?**

Anthropic listed several topics for "Claude Rearview Roadmap Review: November 2026" that bear directly on an admin's work. The first was which recent launches were ready to turn on, together with the admin settings that come with them. Another was what had changed across three areas: Claude apps, enterprise controls and the Claude Platform. Attendees were also to learn where to find setup guides for everything the webinar covered. Alongside these, Anthropic announced a live demo of how one launch works end to end. The session was scheduled for November 19, 2026.